List RBAC Group Members, a beta Claude API endpoint available to Claude Enterprise organizations only, can be called with curl as follows:

```bash
curl https://api.anthropic.com/v1/organizations/rbac_groups/$RBAC_GROUP_ID/members \
    -H 'anthropic-version: 2026-10-21' \
    -H "Authorization: Bearer $ANTHROPIC_API_KEY"
```

The shell variable `$RBAC_GROUP_ID` fills in the group's ID. The key stored in `$ANTHROPIC_API_KEY` is sent as a Bearer token in the `Authorization` header, and the other header sets `anthropic-version` to `2026-10-21`.